Many people at a large retailer share one email domain, but only the data team uses its Claude Console organization. The team's Admin, Omar, wants colleagues to be able to ask for access while he decides who gets in.

Organization discovery lets people find a Console organization at sign-up with a business email address, and its "Require admin approval" mode gives Omar that control. An admin reviews and approves each join request individually, and a person isn't added until that approval happens. The person who asked can choose to continue with a personal account until the request is approved or denied.

Omar selects the mode on the Security page, at New member approval under User provisioning, with Discoverable toggled on for the domain. Organizations with single sign-on (SSO) enabled can't use discovery.